The `/legal-clinic:draft` skill, part of the legal-clinic plugin in Anthropic's claude-for-legal GitHub repository, tells Claude to format a document's caption by the state and local court rules of the jurisdiction set in the clinic's CLAUDE.md configuration file. If local rules were ingested at cold-start, Claude is to use them. If they were not, it falls back to the state default and inserts this flag:

```
[VERIFY CAPTION: local rules not loaded — confirm format against [Court]'s current rules]
```